**Q: For debugging, I'd like an MCP tool that echoes the incoming request, credentials included, back to the agent. It's the agent's own token, so no harm, right? The agents run on self-hosted Claude Managed Agents.**

Strip the token out first. The access tokens that your MCP server receives were obtained through workload authorization grants, the signed JWTs that a self-hosted Claude Managed Agents deployment trades for tokens at an OAuth authorization server. An MCP server that accepts these tokens has to keep them out of two places: tool results and tool descriptions.

An echo tool returns its output as a tool result, so the rule applies to it directly. Check the descriptions that you publish for your tools as well, and make sure that no token appears there.